**Can we still change who has access to a plugin during a key outage?**

*Our customer-managed encryption key is unavailable, and Plugins API uploads in our Claude Enterprise org are failing with 400s. I need to change one group's access to an organization-owned plugin today. Am I stuck until the key is back?*

You can make the change now. Installation settings, which control who can use an organization-owned plugin, work normally while the key is unavailable. The endpoints are:

```
GET    /v1/organizations/plugins/{plugin_id}/installation_settings
POST   /v1/organizations/plugins/{plugin_id}/installation_settings/{target}
DELETE /v1/organizations/plugins/{plugin_id}/installation_settings/{target}
```

With them you can read the settings, set one for the whole organization or for one group, and remove either kind. The operations that fail with `400` during the outage include uploads, archive downloads, and served-version changes.